A cron entry on an old office server reads Terraform outputs every Friday and starts an agent that summarizes the week's orders for a bakery-wholesale business. When the server is off, no summary arrives.

For Managed Agents sessions that start on a schedule, a scheduled deployment is the choice with the Anthropic Terraform provider (`anthropics/anthropic`). It replaces the approach of starting sessions from Terraform outputs, which exists because sessions aren't provider resources. The deployment names its agent in its `agent` argument.

One hazard comes with it: destroying or replacing an agent permanently archives all of that agent's deployments, and the plan doesn't show it. Moving to a new agent takes two applies. The first adds the new agent, repoints the deployment and turns off the old agent's deletion protection; the second removes the old agent.